**File reference best practices in the command-development skill**

The command-development skill in Anthropic's plugin-dev plugin offers four recommendations for file references, the `@` paths that include file contents in a Claude Code slash command. Paths should be explicit and clear. They should also be relative to the project. Commands should check that files exist and handle missing ones gracefully. When a pattern of files is involved, the skill suggests considering the Glob tool.